Tokens, then the certificate authority (CA): that is the sequence when a Claude Enterprise MCP tunnel has both a leaked connect token and a revoked CA. Each cluster or host that used the leaked token gets its new one deployed, on Helm or Docker Compose. As soon as that is finished, the engineer turns to the step that stops the failing calls, which is replacing the revoked CA.